Structured extraction jobs, pipelines that need predictable behavior, and API integrations built on carefully tuned prompts share a need for a model that sticks to the instructions as written. These are the cases where Claude Opus 4.8 generally does better. The benefit comes from its literalism: it interprets a prompt explicitly, which yields precise results and reduces thrash.